A software developer is writing a short guide for her teammates about the add-ons they use with Claude. For the diagramming one, she wants to list exactly which operations it exposes, spelled correctly, so that colleagues recognize the names when they see them.

The add-on is the official Excalidraw MCP app, which appears in the Claude marketplace as the Excalidraw plugin and creates interactive hand-drawn diagrams in Excalidraw. Its marketplace listing names five tools:

- `read_me`
- `create_view`
- `export_to_excalidraw`
- `save_checkpoint`
- `read_checkpoint`

All five names are lowercase, with underscores between the words. Two of them, `save_checkpoint` and `read_checkpoint`, share the word "checkpoint", and two, `read_me` and `read_checkpoint`, begin with "read". She copies the five names into her guide as written and notes that teammates install the plugin through the "Add to Claude" link on the Excalidraw page of the marketplace.